**`userPluginUploadsEnabled` in Claude Desktop on 3P**

`userPluginUploadsEnabled` is a managed configuration key in Claude Desktop on third-party (3P) that defaults to `true`. Set to `false`, it keeps users from uploading plugins or creating them with Claude. The organization's plugins stay in place, and so do plugins that users uploaded earlier. In Claude Desktop 19.39161.0 or later, the **Upload plugin** and **Create a plugin** menu items remain visible, since users add skills with them. Hiding both items requires `skillCreationEnabled` set to `false` as well.